An empty consistency proof from the Access Transparency log (beta) is what you get when the tree size you sent matches that of the latest signed checkpoint. A `400` is what you get when the size is less than 1 or greater than the latest one. If the newest checkpoint has tree size 1207, for example, 1207 yields the empty proof, while 0 and 1208 are rejected. The value in question is `from` on the Compliance API's `GET /v1/compliance/transparency_log/consistency`.